**Allowed `content` for computer use and browser use member results**

A `tool_result` that answers a member of Claude's computer use or browser use toolset accepts narrower `content` than other Claude API tool results. Only `text` and `image` blocks are permitted. Browser use has one addition: its results may include a single `browser_state` block. The browser toolset's tab-management members are a special case, as their results consist of the `browser_state` block alone.